Six times as many images or PDF pages fit into one Claude API request after March 13, 2026: the cap moved from 100 to 600. On the same day, long requests stopped having rate limits of their own. The dedicated ones were removed for all supported models, and an account's standard limits covered every context length. Both changes concerned the 1M token context window, and the 600 figure held only for requests using it.